**`ANTHROPIC_AWS_API_KEY` after the upgrade**

*Quick one. Which header does `ANTHROPIC_AWS_API_KEY` end up in on API version `2026-10-21`? Same if I pass the key in code?*

It ends up in `Authorization: Bearer <key>` instead of `X-Api-Key`, and the AWS client's key option behaves the same way. In the Anthropic SDKs the switch covers the variable plus these options:

| Language | Client or package | Option |
|---|---|---|
| Python | `AnthropicAWS` | `api_key` |
| TypeScript | `@anthropic-ai/aws-sdk` | `apiKey` |
| Go | `aws.ClientConfig` | `APIKey` |
| PHP | `Anthropic\Aws\Client` | `apiKey` |
| Ruby | `Anthropic::AWSClient` | `api_key:` |
| C# | `AwsClientOptions` | `ApiKey` |

The C# row applies to the `Anthropic.Aws` release that depends on v13 of `Anthropic`. Java differs: `apiKey` on its `AwsBackend` builder was already a bearer token.